Midway through each month, a controller at a marketing firm messages team leads to ask which outside apps are charging Claude usage to the company and how much each one has cost so far. The answers come back late and incomplete.

For apps connected through linked billing, the beta feature that lets a Claude Console organization pay Anthropic directly for Claude usage in a third-party app, the Claude Console already holds this information. The Linked platforms page lists each linked app and shows what each one has cost the organization this month.

The same page is where the controls are. Monthly spend limits for linked apps are set there, and a user with the Admin or Billing role can unlink an app there. If one app's cost looks too high, the controller can cap it or end the link from the page where she spotted it.